**Q: Any clever way to use our old security fixes when hunting for new bugs with an LLM?**

One team quoted in Anthropic's guide "Using LLMs to secure source code" (May 27, 2026) did this. They reviewed hundreds of past CVE and security-fix commits and distilled them into "bug-shape" hints. Then they asked the model two questions: was the fix complete, and was it applied everywhere else? The team found three exploitable issues in an hour. In their words, "'What have people exploited in the past' is sometimes a much easier cheat-code towards success than 'find me vulnerabilities in this codebase.'" Anthropic gives the example while describing how to bootstrap a threat model from code, docs and vulnerability history.